**Refactoring exercise: one helper for four document formats**

A script calls the Claude Messages API four times through the Python SDK to make a slide deck, a spreadsheet, a Word report and a PDF. The four calls are near copies of each other. The exercise is to identify what varies and collapse them into one function.

Only two things differ: the prompt, and the `skill_id` of the Agent Skill, which is the pre-built capability for that file format. Skills are declared in the `container` parameter, whose `skills` array sets which ones Claude can use. The model, the `max_tokens` value and the code execution tool, which Skills require, are the same in all four calls.

```python
def create_with_skill(skill_id, prompt):
    return client.messages.create(
        model="claude-opus-5-6",
        max_tokens=16000,
        container={
            "skills": [{"type": "anthropic", "skill_id": skill_id, "version": "latest"}]
        },
        messages=[{"role": "user", "content": prompt}],
        tools=[{"type": "code_execution_20260521", "name": "code_execution"}],
    )
```

With `client` configured beforehand, each original call shrinks to two arguments:

```python
deck = create_with_skill("pptx", "Create a presentation about renewable energy with 5 slides")
sheet = create_with_skill("xlsx", "Create a quarterly sales tracking spreadsheet with sample data")
report = create_with_skill("docx", "Write a 2-page report on the benefits of renewable energy")
invoice = create_with_skill("pdf", "Generate a PDF invoice template")
```

The identifiers map to formats as follows: `pptx` for PowerPoint presentations, `xlsx` for Excel spreadsheets, `docx` for Word documents and `pdf` for PDF files. The helper fixes `type` at `"anthropic"` because all four Skills are Anthropic-managed. Each return value is a Messages API response, and downloading the generated file remains a separate step through the Files API.